Adding credits and reactivating an organization are examples of steps that only Anthropic can carry out for a Claude for Government tenant. When a step of this kind is what remains unfinished on the tenant admin portal's Readiness page, which lists what blocks organizations from using Claude, the tenant administrator gets it moving by contacting their Anthropic representative.